**Why would Anthropic make me add a special header for some features instead of just shipping them to everyone?**

A beta header on Claude Platform is how you reach something early. It gives your request access to an experimental feature or a new model capability that isn't yet part of the standard API.

Resumable Messages are an example. With this feature, a long response that hits `max_tokens` or the server timeout can pause, return a resumption token and finish in a later request. It is in beta on select models, so it sits behind the value `resumption-2026-10-08`:

```
anthropic-beta: resumption-2026-10-08
```

As a beta feature, it is provided under your agreement with Anthropic, such as the Commercial Terms of Service, and the Beta Services section of the Service Specific Terms.